Fine-tuning foundation models on proprietary datasets, with no additional ML (machine learning) infrastructure to manage, was possible for one workforce analytics company because it built on Amazon Bedrock. The company classifies data by location, from metropolitan areas down to zip codes. Anthropic's case study says that two Bedrock capabilities, prompt management and model customization, were essential for the role mapping project at this company, Aura Intelligence.